The streaming mode of Claude's SDK tool runner (beta) changes what each iteration of the runner gives you. The tool runner is the SDK helper that runs tools when Claude calls them and manages the request/response cycle. With streaming enabled, every iteration yields a stream object, and iterating that object produces the events of one turn's response as they arrive. A turn corresponds to one API call. The PHP tool runner does not currently stream, and the Rust SDK has no tool runner.

```python
for message_stream in runner:      # one pass per API call
    for event in message_stream:   # events within that turn
        print("event:", event)
```